**We're about to enable `require_loaded_settings` on our Claude apps gateway, and I'd rather not wreck anyone's afternoon. Is there a safe rollout order?**

There is. The setting makes the gateway reject most programs other than Claude Code with a `403`, so finish these four steps, in this order, before switching it on:

1. Get developers onto Claude Code v2.1.340 or later.
2. Get them onto Claude Desktop v18.57950.0 or later, and serve Desktop's configuration from this gateway.
3. In every policy with Claude Code settings, add `CLAUDE_CODE_GATEWAY_HINT_HEADERS: "1"` to `env`, then wait an hour so open sessions load it. Anyone on a Claude Code version before v2.1.340 is prompted to approve the variable, and declining makes Claude Code exit.
4. Warn developers that `claude plugin eval` will stop working.

Every gateway replica also needs Claude Code v2.1.340 or later.